A hotel group runs one Slack workspace per region inside a Slack Enterprise Grid. A developer generating a per-region summary of Claude's configuration notices that a recently added region has no row at all.

The summary starts from List Slack Workspaces in the Claude Tag API, called with `include_inherited` set to `true` so each workspace includes values inherited from the organization's Slack defaults. The API is in beta and open only to Claude Enterprise organizations. It doesn't list Grid workspaces that aren't set up, which would explain the missing region. Because the script loops over the returned workspaces to fetch their channels, it never visits an omitted workspace. The developer should check claude.ai for Grid workspaces that aren't set up and add them to the summary separately.